**Q: Does every developer have to type in the LLM gateway URL and key for Claude Code by hand? I assumed so.**

Not necessarily. An LLM gateway is the proxy an organization runs between Claude Code and the model provider, and administrators can hand out its address and credential centrally. They have three channels for doing so: managed settings, device management, or an `apiKeyHelper`. With any of these in place, Claude Code reads the gateway address and credential when it starts up. Before configuring anything manually, start `claude`, run `/status`, and look for the `Anthropic base URL` line and a credential line on the **Status** tab. Your organization may have set both already.